# Lab notebook: cataloguing a seed library with the Claude API, 2025

These invented notebook entries follow a volunteer who catalogued seed packets through the Claude Messages API.

**February 25.** Yesterday's release added vision support to Claude Haiku 3.5, so that model can now analyze images such as our packet photos. It also brought token-efficient tool use, an implementation that improves overall performance when Claude uses tools. Our inventory lookup is a tool, so I noted it.

**February 28.** URL source blocks arrived on February 27. An image or a PDF can be referenced through its URL, which removes my base64-encoding step for the photos and growing guides that we host online.

**May 2.** A request with a cached growing guide failed validation. Cache control is the marker used for prompt caching, and as of May 1 it must be specified in the parent `content` block of `document.source` or `tool_result`. I had put it on a middle block inside `document.source.content`. A marker on the last inner block would have been applied to the parent automatically, for backward compatibility. A marker on any other inner block is a validation error. The same rule covers `tool_result.content`. I moved mine to the parent.

**May 23.** Two betas launched on May 22. The Files API accepts uploads that can be referenced in the Messages API and in the code execution tool. The code execution tool lets Claude run Python code in a secure, sandboxed environment. I plan to upload the germination records and have Claude compute rates per variety.